**`otlpHeaders`**

`otlpHeaders` in Claude Desktop on third-party (3P) sets routing headers for the telemetry export to the organization's OpenTelemetry collector. Its content is a JSON object that maps each header name to its value, and that object is written as a JSON string. An example of the object:

```json
{"X-Scope-OrgID":"tenant-a","X-Tenant":"agency"}
```

The app handles the value as routing settings, not as a credential, and doesn't encrypt it on the device.